`mcp_tool_result` is the response block in which the Claude API's MCP (Model Context Protocol) connector includes images that a tool returns. Support for images from MCP tools launched in beta on December 18, 2026, and it depends on the `mcp-client-2026-11-21` beta header. With that header on the request, Claude receives the tool's images, and the developer finds them in the block.